`room:read:admin` is a classic Zoom OAuth scope described as "View all users' Zoom Rooms information". Every API associated with it in the Zoom plugin's scopes reference (anthropics/knowledge-work-plugins) is a Get or List operation. The coverage includes Zoom Rooms themselves, their profiles, settings, locations, devices and device profiles, along with Digital Signage content and playlists and the Zoom Rooms virtual controller URL.